**Q: Our Claude Fable 5.2 calls never include a `thinking` parameter, so I assumed thinking was off. If I add adaptive thinking for a test, am I changing how the model runs?**

The assumption is mistaken. On Claude Fable 5.2, a Messages API request with no `thinking` key already runs with this configuration:

```json
{"type": "adaptive"}
```

Writing it out explicitly gives the request the thinking type it had all along. This helps when testing preserved thinking, the check that ties replayed thinking blocks to their earlier conversation: you need a `thinking` object to hold the beta `block_binding` setting (header `thinking-binding-controls-2026-08-01`), and adding one with type `adaptive` matches the Claude Fable 5.2 default.